A script that expects Claude's reply as one plain string has to go a level deeper, because the Messages API wraps the answer in blocks. Find the entry marked `"type": "text"` and read its `text` field. That entry lives in the `content` array of a JSON object labeled `"type": "message"` and `"role": "assistant"`. The same parsing logic handles output from cURL and output printed by `ant messages create`, the `ant` CLI command, since both show identical fields.